Passcodes in Claude's built-in browser are shared codes that a page asks for, such as the one for an event. Claude can ask the user for the passcode or offer one it found, and a passcode that Claude finds stays in the chat. The feature needs the latest version of Claude Desktop and isn't available in every organization. On Team and Enterprise plans, the **One-time sign-in codes** setting must be on before Claude can offer a passcode it found.